**I use "Automatically approve" mode with the Microsoft 365 connector. I assumed sending mail or changing my calendar still always needed my OK. Is that right?**

No. In "Automatically approve" mode, Claude can send or forward email, send Teams messages, create, change, delete, or respond to calendar events, and set an automatic reply without asking you. Two things bring the prompt back: an automated check flags the action as risky, or your organization requires approval. That automated check can miss risky actions. If you want to approve these actions yourself, use Manual, or set the tool's permission to "Always ask" where that option is available to you.